**Decision guide: does the SAP MDK MCP Server fit a mobile project?**

A team browsing the Claude marketplace can check the SAP MDK MCP Server plugin against its project by asking three questions.

*Is the app built with the SAP Mobile Development Kit?* That kit, known as MDK, is what the plugin targets. Its listing opens with the description "AI-assisted development of SAP Mobile Development Kit (MDK) applications." No other development kit is named there, so an MDK project is the case that the plugin is presented for.

*Does the work match one of the stated activities?* According to the listing, the plugin serves to "Create, validate, migrate, and deploy cross-platform mobile apps." A team that is starting a new MDK app falls under the first verb. Checking an app falls under the second, migrating one under the third, and deploying one under the fourth.

*What does the plugin supply?* It provides a set of four tools, named `mdk-create`, `mdk-gen`, `mdk-manage`, and `mdk-docs`. The listing presents these names without descriptions or parameters, so a team that needs to know exactly how a given tool works will not find that detail on the marketplace page.

When the first two answers are yes, the project matches what the SAP MDK MCP Server is listed for, and the page's "Add to Claude" link is the next step.